The Python call `client.organization.rate_limits.list(model=...)` in the Anthropic SDK has one specific failure tied to its argument: the Claude Rate Limits API returns a 404 error when the string matches no rate limit group. A rate limit group is a set of limits that can be shared by several model versions. Every model that the organization has access to matches its group, so an accessible model never causes this error. The call needs Admin API credentials.

```python
client = anthropic.Anthropic()

rate_limits = client.organization.rate_limits.list(model="claude-opus-5-6")
```